A maintenance lead at a bottling plant has dense plant drawings and sensors that are already installed. He asks whether an AI system could use what he has, and whether it would still be useful once a repair is under way.

The William Grant & Sons distillery in Scotland shows both uses. There, IFS Nexus Black's Resolve, an AI assistant built on Claude, lets the distillery predict failures before they happen. Anthropic's customer story on IFS Nexus Black says Resolve reads complex plant schematics like a trained engineer and connects to existing sensors to catch problems early. During repairs it does a second job, diagnosing faults in real time. The story credits that real-time diagnosis to a combination of Claude's multimodal capabilities, which cover images as well as text, and the domain expertise of IFS, a software company with four decades of industrial experience.